**Decision Guide: Matching a Firm's Goal to a Zocks Capability**

Zocks is an AI assistant for financial advisors, powered by Claude. The capabilities below are as Zocks describes them on the Claude Marketplace.

**If the goal is growth from current clients,** look at searches across the book, which is the client base the firm already has. A firm can identify each client who took in proceeds from a business sale this quarter with no review afterward. It can also find clients who mentioned a friend going through a liquidity event. Each office then receives a list to act on.

**If the goal is understanding service quality,** look at conversation intelligence. This capability reports which topics come up with clients, how clients feel, and where service is thin, and it covers every office and advisor. Zocks says it supplies the evidence a firm needs to coach the rest of the team to the standard of its top advisors.

**If the goal is custom workflows,** look at the option to build on Zocks. A firm can connect Zocks client intelligence to its internal tools and AI agents. Workflows built this way run on the same client data that the firm's advisors use every day.

**If the question is how to pay for it,** Zocks is available through the Claude Marketplace. Organizations that already hold an Anthropic commitment can put it toward Zocks.